**Claude Code Action setup guide: scope of the secrets rule**

The Claude Code Action setup guide, `docs/setup.md` in anthropics/claude-code-action, does not limit its advice on GitHub secrets to the Anthropic API key. It says the practice of storing values as secrets applies to all sensitive values, and it names API keys, access tokens and credentials. The guide adds a second recommendation: always use short-lived tokens when possible.